An SDK repository's `examples/` directory serves as the reference for exact syntax in that language. For an Anthropic SDK feature such as refusal fallbacks, a TypeScript developer should read the programs in `anthropics/anthropic-sdk-typescript` instead of translating a sample written for Go or Python. The SDKs spell names differently: the beta agents namespace is `client.beta.agents` in Python, `client.Beta.Agents` in Go and `client.beta().agents()` in Java. Rust's `examples/` directory has no refusal-fallback programs.